Anthropic's data plugin for Cowork consists of 10 skills and 8 Model Context Protocol (MCP) servers, as described on April 22, 2026. The servers are for apps such as Snowflake, Databricks, BigQuery and Hex. Anthropic offers the plugin as its example of bundling skills, which teach an agent how to use tools, with MCP servers, which give the agent access to tools and data in external systems.